**I already gave the corporate-legal plugin my thresholds during setup, so I'm a bit puzzled. Why does it ask about thresholds again for each deal?**

Review thresholds can shift with the size of the deal, so a house figure may not fit every transaction. The cold-start-interview skill in the corporate-legal plugin of Anthropic's claude-for-legal repository therefore includes a question about deal-specific threshold differences in its `--new-deal` interview, the lighter M&A setup run when a live deal starts. The skill's own example is that "a $50M deal may review smaller contracts than a $1B deal." The question concerns differences only, and your house approach remains as recorded in the plugin config.